The operations lead at a small trading firm gets a request from an analyst who wants to connect a blockchain data service to Claude. He has three questions first: what login it needs, what it costs to use, and whether it could touch the firm's money.

The listing for the Nansen plugin in the Claude marketplace answers them. Access requires signing in with a Nansen account. The plugin has 16 tools in two groups. Thirteen are data tools, which are read-only and use Nansen API credits, so the analyst's token and wallet questions draw on credits. The other three are feedback tools, which are free and cannot trade or move funds. On the matter of money, then, the data group only reads, and the feedback group is stated to have no ability to trade or transfer anything.